Claude Opus 5 differs from the concise default style of Claude's latest models: the responses it writes for users can run long when nothing in the prompt addresses length. Turning down the effort setting is not a dependable fix, since a lower value does not reliably make those responses shorter. The recommended approach on Claude Opus 5 is an explicit instruction in the prompt asking for conciseness.